**Q: Did businesses using Vambe really sell more? I heard conversion went up by something like 40 to 60 percent.**

That matches the reported figure. According to the Claude Platform case study on Vambe, the Chilean startup that automates sales conversations on WhatsApp and Instagram, its customers saw 40-60% higher conversion rates. The baseline was those customers' previous sales processes, which included both manual workflows and prior AI models. The case study also reports a capacity gain: Vambe's customers could handle two to three times more customer volume with the same team size. It links this business impact to the improved reliability of handoffs between Vambe's AI agents after the move to Claude.